The `/demand-received` skill of the claude-for-legal litigation-legal plugin ends its triage of a demand letter with a handoff that depends on what the user chooses. Choosing to create a matter sends the work to `matter-intake`, pre-populated. Choosing to respond with a counter-demand sends it to `demand-intake`, also pre-populated. Linking the letter to an existing matter means updating `related_matters` in the matter log. If the demand is treated as standalone, no further action follows.